# Decision Guide: Which Section of Claude with Amazon Bedrock Fits Your Goal?

The Claude Academy course Claude with Amazon Bedrock groups its lessons by topic. This guide matches four common goals to the section that addresses each.

**You want to write better prompts.** Go to "Prompt engineering." After an opening lesson of the same name, it teaches four techniques: being clear and direct, being specific, adding structure with XML tags, and providing examples.

**You want to build a retrieval pipeline.** Choose "Retrieval Augmented Generation," abbreviated RAG. Text chunking strategies and text embeddings come early, followed by the full RAG flow and a lesson on implementing it. The later lessons cover BM25 lexical search, a multi-search RAG pipeline, reranking results and contextual retrieval.

**You need one particular capability of Claude.** "Features of Claude" is the place for extended thinking, image support, PDF support and citations. Prompt caching has two lessons there: "Prompt caching" and "Rules of prompt caching."

**You want to study agents.** The "Agents" section shows Claude Code in action, then covers enhancements with MCP (Model Context Protocol) servers, parallelizing Claude Code and automated debugging. Two lessons treat Computer Use and how it works, and the section finishes with qualities of agents.

Two boundaries are easy to get wrong. PDF support and citations belong to "Features of Claude," not to the RAG section. Claude Code and Computer Use are both taught under "Agents," not under "Features of Claude."